Amira, the AI reading technology from Amira Learning, drives far greater reading growth than other leading reading technologies, according to Anthropic's case study, which attributes the finding to multiple independent research studies. The case study gives two figures: students reading with Amira experience 70% faster reading growth, and they gain a minimum of 7+ extra weeks of growth in one school year.